Whenever a new model release ships, someone building with models has to decide which one suits their particular use case. The Code with Claude session described as helping with that decision is "Picking the right model." According to its page at claude.com/code-with-claude/session/sf-picking-the-right-model, it offers "Hands-on techniques for testing and comparing models against your use case, so you can make a confident call each time a new release ships."